An engineer on a pet-food manufacturer's internal supplier-email summarizer plans to start sending requests today and sort out the activity-recording toggle next week, expecting the records to fill in afterward.

They might not. In a workspace with Enterprise Frontier Safeguards (EFS), in beta on Claude Models on Google Cloud (Anthropic managed), a request sent while the Compliance API is off might not have a Transcript. Turning the API on later doesn't guarantee one for those earlier requests.

The check belongs before the first request. Open the Claude Console's Compliance page at platform.claude.com/data-controls/compliance and confirm that the **Compliance API** toggle is on, then keep it on. During workspace setup, open that page in another tab so that the unsaved Data retention page stays in place.